A hunting and fishing gear store generates product descriptions with Claude against a cached catalog. The developer reused a generic error handler that waits ten minutes before trying any failed job again, and refused descriptions go through it on their way to a second model. Those second attempts cost as much as caching the catalog from scratch.

The wait is the problem. The store already uses fallback credit, the Claude Platform beta enabled with `fallback-credit-2026-07-01`, in which a refusal carries a token that lets the retry pay the fallback model's cache read price for previously cached tokens. That token lasts 5 minutes. A retry sent later finds it expired and pays the cache write price. Refusals therefore need their own path that retries inside the 5-minute window. A retry already served at the normal price is never credited later.